Permission to send files on the user's behalf is the only thing the assistant receives, and the WeTransfer password is never visible to it, according to the marketplace listing of the WeTransfer plugin for Claude. The same listing says that sign-in happens securely with the user's WeTransfer account and that disconnecting, possible at any time, revokes access.